**Our team gets Claude through Amazon Bedrock. My understanding is that Anthropic's shopping and merchant agent blueprint isn't tied to the Claude API. Can you confirm?**

That understanding is correct. Anthropic's commerce agents blueprint, a working reference for a shopping agent that acts for the customer and a merchant agent that acts for the store, runs on four platforms: the Claude API, Amazon Bedrock, Google Cloud, and Microsoft Foundry. Anthropic named all four when it announced the blueprint on Sep 2, 2026. Amazon Bedrock is on that list, so the platform your team already uses is one that the blueprint runs on, and the same holds for teams on Google Cloud or Microsoft Foundry.